**When `ClusterSPIFFEID` is available**

`ClusterSPIFFEID` is a custom resource usable on clusters that run spire-controller-manager. It declares SPIRE registration entries, which map a workload's runtime selectors to a SPIFFE ID. For a workload that calls the Claude API through Workload Identity Federation, an entry declared this way takes the place of one made by calling `spire-server entry create` directly. The condition matters: the declarative option depends on spire-controller-manager running in the cluster.